Suppose one of your organization's encryption keys stops working and your operations team wants a server of its own to be notified. On Claude Platform, Anthropic can send that news as an event to a URL you choose, which is called an organization webhook endpoint. The feature is in beta on the Claude API. You set up and maintain these URLs through Admin API requests under `/v1/organizations/webhooks`, and the Claude Console covers the same job for some event types only.